**Q: I've got a 128×128 JPEG of our team logo lying around. Good enough as the icon for my MCP Bundle?**

No, it misses on both format and size. The icon for an MCP Bundle (`.mcpb`), which packages a local MCP server for one-click installation in Claude Desktop, must be a PNG with transparency, so a JPEG doesn't qualify. The minimum size is 256×256px, and 128×128 falls below that. The recommended size is 512×512px.

Export the logo again as a transparent PNG at 512×512px, save it as `icon.png` in the bundle root or at a custom path, and reference it in `manifest.json`. The icon itself is optional, but one that you include has to meet these requirements.